Stray POST requests keep showing up in the logs of a veterinary clinic's appointment agent. The endpoint that wakes its worker accepts all of them, and the developer has been filtering by user-agent string.

A webhook handler for a Claude Managed Agents (beta) self-hosted worker verifies payloads with the webhook signing key instead. The key begins with `whsec_` and is exported on the handler host:

```bash
export ANTHROPIC_WEBHOOK_SIGNING_KEY="whsec_..."
```

In the Python SDK, `client.beta.webhooks.unwrap()` receives the raw request body, decoded from bytes, plus the request headers. A valid signature yields the event. A failed check raises `standardwebhooks.WebhookVerificationError`, which Anthropic's sample handler turns into a 401:

```python
try:
    event = client.beta.webhooks.unwrap(raw.decode(), headers=headers)
except standardwebhooks.WebhookVerificationError:
    return {"error": "signature verification failed"}, 401
```